A developer at a diagnostics startup is documenting which tools Claude has for looking things up in a biomedical connector, and he wants to know whether there is one general lookup or several. The Amass Connector, listed in the Claude marketplace, has six search tools, one for each of its data collections, which Amass calls Cores:

```
search_amass_biomedcore_records
search_amass_drugcore_records
search_amass_genecore_records
search_amass_patentcore_records
search_amass_regulatorycore_records
search_amass_trialcore_records
```

The Core is named in the middle of each tool name. In order, the tools search publications and conference abstracts in BioMedCore, drugs and molecules in DrugCore, human genes in GeneCore, life science patents in PatentCore, FDA and EMA approvals in RegulatoryCore, and clinical trials in TrialCore. PatentCore is in Preview.